**Highest-value downstream uses of Zoom Scribe**

Post-call summaries, ticket enrichment, compliance/audit logging, searchable archives and customer-support QA workflows are ranked as the highest-value downstream use cases in the Scribe samples validation of the Zoom plugin for Claude. According to that reference, two Zoom blog posts reinforce the list, one titled `introducing-zoom-ai-services` and the other `voice-insights-modernize-customer-support-with-scribe`.